The `user` message that returns tool results to Claude Sonnet 5.5 or Claude Haiku 5.5 is also where the user's new words belong, as a `text` block after the final `tool_result`. Notices from the harness (the code running the agent) follow in their own mid-conversation system message:

```
user:   tool_result, tool_result, text (the user's words)
system: harness notice, such as a reminder
```

A notice and the user's words must never share a block. Both models are trained to resist prompt injection through tool results, so a system message right after a tool result can be treated as untrusted and ignored.